**How do I check whether my primary endpoint is standard for the field?**

*I'm new to protocol writing, and my reviewer asked whether our main outcome measure matches what other late-stage diabetes studies use. Reading dozens of registry entries by hand sounds miserable. Can Claude do this faster?*

With the ClinicalTrials.gov connector enabled in Claude, you can ask which endpoints are typical for a disease area and phase. An endpoint is the outcome a trial measures. A prompt like this one fits your case:

```
What are the most common primary endpoints used in Phase 3 diabetes trials?
```

This is endpoint benchmarking. The connector's `analyze_endpoints` tool has an aggregate mode that identifies common endpoint patterns across multiple trials in a therapeutic area. Swap in another condition or phase to benchmark a different protocol.